Which of the three documents from a new prospect's intake get reviewed before they go anywhere? A wealth firm's reviewer of outgoing communications asks this while evaluating Anthropic's Claude for Financial Advisors plugin. Step 4 of its prospect-intake skill answers by audience. The skill runs `/compliance` on two outputs: A, the Prospect Summary, a plain-English account of what the firm received, and C, the What-to-Expect Memo, a friendly note on next steps. Its reason is that both are prospect-facing and fall under the same marketing/antifraud rules as client communications. Output B, the Analyst Handoff, holds the line-item detail that the firm's analysts use to build the full proposal. It is not prospect-facing, so it stays internal and does not go through `/compliance`. The reviewer will find review files for two documents and none for the handoff.